Twenty-five real content execution tasks, spread across easy, medium and hard levels, made up one test used to compare AI models for enterprise campaign work. The range ran from adding a compliance disclosure component to building complete dynamic web pages and emails that had multi-section layouts and tables. This framework is one of several built by Gradial, the marketing execution startup, which keeps evaluating models on real customer workloads to select the best one for a task.